**Claude Tag catch-up and connections**

The Claude Tag catch-up use case, in which @Claude summarizes Slack threads and channels, needs no connections. Connections are something an admin can add to a Slack channel for Claude to access, and catch-up does not depend on any of them because it works on Slack history alone. One-off recaps and the scheduled morning rollup both draw on the messages already in the channel or thread.